**Our team wants to watch Claude conversations arrive live for analysis. We have no rules to enforce, so is there any feature for us?**

Yes, if you are a Claude Enterprise organization: Inference hooks, which are limited to those organizations, work as an archive feed. You run an AI security server, an HTTPS service to which Anthropic sends a signed `POST` for each governed request. The frame in that request carries the conversation transcript.

Normally the server chooses between allow and deny. An archive skips the decision and answers every frame with HTTP 200 and this body:

```json
{"action": "allow"}
```

Once that reply has gone out, the server stores the frame it received. You capture transcripts in real time without policing them.